**Our Claude Team invoice has a line called "Applied balance." Did we get a discount?**

*Nobody here asked for a promotion, and my manager is worried it's actually some extra fee.*

It's neither a discount on that invoice nor a new charge. On a Claude Team plan purchased directly on the web, "Applied balance" means a credit that was already on your organization's account was used to pay part or all of the invoice.

Such credits come from one of two places: an overpayment on an earlier invoice, or a credit note, which Anthropic issues when it refunds part of an invoice after sending it. You don't have to request anything, as the credits are applied to your next invoices automatically.